Hardcoded credentials are API keys, tokens or passwords written into an Agent Skill's files or scripts. The enterprise risk tier assessment rates them High concern, since the secrets become exposed in Git history and in the context window. Credentials should never appear in Skill content. They belong in environment variables or secure credential stores, and the review checklist includes a step to verify that none are embedded before the Skill is deployed.